**Why does shutting down a teammate in Claude Code take so long? Is it hung?**

A delay by itself doesn't mean it's hung. Slow shutdown is a known limitation of agent teams, the experimental Claude Code feature where a lead session coordinates several teammate sessions. A teammate finishes its current request or tool call before it shuts down, and that can take time. If the teammate was in the middle of a long tool call when shutdown was requested, it completes that call first and only exits afterward, so the wait depends on what it was doing at that moment.